**Q: Claude Code ignored one of my permission rules and called it "malformed". What shape is a rule supposed to have?**

A permission rule in Claude Code takes one of two forms: a tool name alone, `Tool`, or a tool name with content in parentheses, `Tool(content)`. The second form must end at its closing parenthesis. If a rule in one of your settings files has text after that parenthesis, or is missing one of the two parentheses, Claude Code skips it and reports it as a `Malformed Tool(content) rule`.

```text
Bash(ls) x     malformed: text follows the closing parenthesis
Bash(ls *)     valid: ends at the closing parenthesis
```

Parentheses inside the content don't break the shape, because Claude Code reads those as literal characters.